A PDF that is already hosted at a web address can be referenced by that address in a Claude API request, with no base64 step in the Go program. Text that was never a PDF can be sent as a document too. For these two cases the Anthropic Go SDK offers alternatives to `Base64PDFSourceParam` as the argument of `anthropic.NewDocumentBlock`: the hosted file uses `URLPDFSourceParam`, and the text uses `PlainTextSourceParam`.

```go
hosted := anthropic.NewDocumentBlock(anthropic.URLPDFSourceParam{URL: "https://..."})
notes := anthropic.NewDocumentBlock(anthropic.PlainTextSourceParam{Data: "..."})
```